**Q: Why did MCP need a whole proposal about extensions? I assumed there had always been a process for them.**

There hadn't been one. The motivation given in SEP-2133, the Model Context Protocol (MCP) proposal on extensions created on 2025-01-21, was that MCP lacked any form of guidance on how extensions should be proposed or adopted. With no process in place, several questions were left open, among them how extensions are governed, what expectations apply to implementations, and how extensions should be referenced in the specification. SEP-2133 responded by defining a governance model and a presentation structure for optional extensions. That description of the gap reflects the situation when the proposal was written; SEP-2133 has since reached Final status.